An idea like "hand warmers" cannot be bought until it becomes a particular product with a price and a place that has it. A shopper gets there by setting conditions: a ceiling such as under $25, good reviews, a preference for pickup at a nearby store this week, and online options as a fallback in case ordering proves necessary. Giving those conditions to Claude and asking it to search the web produces matching products that fit the budget.